A boutique adviser's slide template has a row for each competitor's market share, but her research has no such figures for two private rivals. A colleague suggests a plausible guess.

The content mapping reference (`slide-templates.md`) in the pitch-deck skill of the Pitch Agent plugin, in Anthropic's anthropics/financial-services GitHub repository, rules that out: "Do not: Fabricate data or make unsupported estimates." When a template requires more data than is available, it offers four options. The gap can be flagged explicitly for user review. The area can be marked "Data not available" with an explanation. Additional sources can be searched if appropriate. A template adjustment can be recommended if the data doesn't exist.

The adviser looks for further sources first. Finding none, she marks the two cells "Data not available," adds a short explanation, and flags the gap for the partner who will review the deck.